Which workspace changes can't be rolled back when a company prepares Claude Platform to carry customer traffic under Enterprise Frontier Safeguards (EFS)? One happens automatically: the workspace permanently gains the record of Anthropic personnel access to covered data, known as Access Transparency. Another depends on the company's choice. If it decides to use a customer-managed key, which EFS doesn't require, attaching that key to the workspace is final.